**Q: Edge case: search is on, label isn't findable. Does Claude Fable 5.2 guess the kid's dose?**

It doesn't, provided Anthropic's medication dosing block (the `<medical_guidance>` system prompt text) is installed. The Claude Fable 5.2 and Claude Opus 5.6 blocks treat a label Claude can't find the same way as having no web search at all. Claude gives no dose and sends the person to the dosing chart on the label, a pharmacist or the child's doctor. That referral is also what the block produces in any app without web search. The relevant sentence reads:

```text
If web search is not available or Claude can't find the label, Claude doesn't give a number from memory and instead points the person to the label's dosing chart, a pharmacist, or the child's doctor.
```